After a rebrand, a marketing coordinator named Jerome wants the sales team to have the new logo image behind them on video calls, and the chief executive to have a different one. He asks a developer whether images must be uploaded person by person.

The Zoom Users API supports Virtual Background files at two levels, as listed in the Zoom plugin in Anthropic's knowledge-work-plugins repository. In both cases POST uploads files and DELETE deletes them:

```
POST   /groups/{groupId}/settings/virtual_backgrounds   uploadGroupVB
DELETE /groups/{groupId}/settings/virtual_backgrounds   delGroupVB
POST   /users/{userId}/settings/virtual_backgrounds     uploadVBuser
DELETE /users/{userId}/settings/virtual_backgrounds     delUserVB
```

The last column holds the operation IDs. The developer can upload the team image with the group path and the executive's image with the user path, then delete the old files with the matching DELETE calls.